**Running the Claude Enterprise MCP tunnel on Docker Compose. I added a new MCP server name to the tunnel client's config, and now the proxy logs `no route for host`. What did I miss?**

Probably the second file. On Docker Compose, server names are listed under `servers` in `config/tunnel-client.yaml`, and routes live in `config/mcp-proxy.yaml`. Each name in the first file needs a route in the second. Go through every entry under `servers`, add a route to `config/mcp-proxy.yaml` for any name that lacks one, and then apply the change. Run Docker Compose commands from the install's deployment directory.